# Anatomy of a web search response in the Claude API

When Claude uses its built-in web search tool, the Claude API response is made of several types of blocks, each of which records a different part of the work. (The tool is available only after the organization enables Web Search in the settings console.)

| Block | What it holds |
|---|---|
| Text blocks | Claude's explanation of what it is doing |
| `ServerToolUseBlock` | The exact search query that Claude used |
| `WebSearchToolResultBlock` | The search results |
| `WebSearchResultBlock` | One individual result, with a title and a URL |
| Citation blocks | Text that supports Claude's statements |

Two of these names are easy to confuse. `WebSearchToolResultBlock` is the container for the results, whereas each `WebSearchResultBlock` is a single entry with its own title and URL.

Consider a question about building stronger legs. The `ServerToolUseBlock` might show that Claude searched for "best exercises building leg muscle strength scientific research". Because the query is recorded exactly, a developer does not have to guess what Claude looked for. The `WebSearchToolResultBlock` then carries what the search found, which could include a `WebSearchResultBlock` for a page on nih.gov.

Citations link the answer to its evidence. Each one includes the specific text that Claude used to support its answer, together with the URL of the page that the text came from. A result block shows that a page was found, and a citation shows which piece of information in the answer came from which page.